Every morning, a site reliability engineer approves the same shell command in his team's internal agent, and he wants an approval that can stick.

The agent uses the TypeScript Agent SDK, where the `canUseTool` permission callback returns a `PermissionResult`. The allow form needs only `{ behavior: "allow" }` and has four optional fields: `updatedInput` (a `Record<string, unknown>`), `updatedPermissions` (a `PermissionUpdate[]`), `toolUseID` and `decisionClassification`.

The callback's `suggestions` option holds suggested permission updates that prevent a repeat prompt, and they can be returned:

```typescript
canUseTool: async (toolName, input, options) => ({
  behavior: "allow",
  updatedInput: input,
  updatedPermissions: options.suggestions
})
```

A Bash suggestion with the `localSettings` destination writes the rule to `.claude/settings.local.json` and persists across sessions. When `suppressAlwaysAllowRule` is `true` (Agent SDK v0.3.268 or later), the app shouldn't offer a persistent always-allow choice. `updatedPermissions` holds at most 4,096 items, counting updates, rules and directories; beyond that, Claude Code denies the call.